**Q: In reports from the earnings-reviewer plugin, chart captions go underneath and only the charts need attribution. Have I got that right?**

Both parts are mistaken. The formatting rules of the plugin's earnings-analysis skill, in Anthropic's financial-services repository, put the caption above each chart in the form "Figure X - [Title]". Below the chart goes a "Source: [Source]" line, and every chart also needs professional styling.

Tables need attribution too. Every table in the earnings update report must have a source line at the bottom, clear column headers and shading for its header rows. The detailed estimates table in the template, for example, ends with "Source: [Firm Name] estimates".